Noor, a second-year student, copied a folder into a hidden directory on her laptop by following a classmate's instructions. She isn't sure that she picked the right path, and she doesn't want to discover the mistake halfway through her coursework.

The folder was the MCP Apps skill. A skill is a set of instructions and resources that an AI coding agent loads when relevant, and this one teaches the agent to create MCP Apps, interactive UI applications for the Model Context Protocol (MCP). Checking the installation takes a single question to the agent:

```
What skills do you have access to?
```

The name `create-mcp-app` should appear as one of the available skills. If it is absent, Noor can compare her path with her agent's skills directory, which for a global Claude Code install on macOS or Linux is `~/.claude/skills/`.